**In the TypeScript Agent SDK, should I hide my subagent retry spinner once `attempt` reaches `max_retries`?**

No. Under persistent retry, `attempt` in `subagent_retry` can climb past `max_retries`, so the counters can't tell you when retrying has ended. Clear the indicator in either of two cases:

- A later `tool_progress` message with the same `parent_tool_use_id` arrives carrying neither `subagent_retry` nor `heartbeat: true`.
- The tool's result message arrives.

A frame with `heartbeat: true` only reports that the call is alive, so leave the indicator showing when you receive one. `subagent_retry` is the object sent while a subagent waits out an API error backoff, and both it and `heartbeat` require Agent SDK v0.3.214 or later.